**Q: My Claude Tag provisioning run died halfway. If I restart it from the top, which responses should I expect for the steps that had already finished?**

Apart from creating a Bundle, a repeated change leaves the resource as the first request left it. In the Claude Tag API beta (Claude Enterprise organizations only), expect these:

* **Attaching a Bundle again:** `200` with the existing Bundle target.
* **Adding the same credential again:** `409` with `credential_already_exists`.
* **Adding the same domain entry again:** `409` with `domain_already_exists`.

Neither `409` adds a duplicate, so your script can move on to the next step. Handle Bundle creation separately: a repeat creates a second Bundle, so list your Bundles before resending that request.